A logistics company's IT administrator started getting messages from dispatchers who had read that Claude could now carry out browser tasks on its own. Some wanted to begin that afternoon. She needed to know whether that decision belonged to each employee or to her.

The product in question is Claude in Chrome, which lets Claude take actions in the browser. Anthropic's general availability announcement for it states: "Enterprise admins control whether Claude in Chrome is on for their organization." The product is available on every paid plan, but in an Enterprise organization the admin decides whether it is turned on.

As her company's Enterprise admin, she makes that decision, and it applies at the level of the organization. A dispatcher who wants to use Claude in Chrome at work depends on her having it on, so the requests had reached the right person.